**Frame layout to confirm when Zoom video looks wrong**

A raw frame buffer should be `width * height * 1.5` bytes, with its three planes running Y first, then U, then V. Sizing U and V at one half each is a mistake, because each is one quarter. This is YUV420 (I420), the format in which the Zoom Windows Meeting SDK provides raw video, and reading it as RGB is another error to look for. These layout points, plus correct handling of rotation, make up the corrupted-frames checklist in the Zoom plugin's raw video capture guide.